**Where's the field in the response that hands me the trimmed conversation, so I can swap it in for the next request?**

You don't need one. Context editing, a beta feature of the Claude API enabled with the `context-management-2025-06-27` header, runs on the server. The API applies your edits, such as clearing old tool results or earlier thinking blocks, before the prompt reaches Claude. Your application goes on storing the complete conversation exactly as it happened and sends that full history with each request. Because the trimming lives on the API side, there is no edited version for your code to fetch, store or reconcile. Append new messages to your original list as usual and include your `context_management` settings in the request.